An average of 4 characters per token is the rule of thumb that the Claude Cookbook guide "Summarization with Claude" applies to keep a long document within a token limit. With the default of 180000 tokens, the Python slice keeps the first 720,000 characters and discards the rest:

```python
text[: max_tokens * 4]
```

Since the ratio is an assumption, the real token count of the kept text can differ from the target, and the end of a longer document is simply cut off. The slice is the return value of `prepare_for_llm(text, max_tokens=180000)`.